The Linear bridge in Anthropic's claude-quickstarts repository has to know which Managed Agent and which environment to use. It looks first in `claude-lock.json` for the two IDs, and only where that lockfile lacks an entry does it turn to `CLAUDE_*_ID`. In the Linear × Claude Managed Agents quickstart, this lookup with its fallback is implemented in `src/resources.ts`.